**If I switch on logging for Claude in Agent Platform, does that mean Google or Anthropic gets to read our prompts? Also, how long should we hold the logs?**

No. The tool for logging prompts and completions on Claude Models on Google Cloud (Google managed) is Agent Platform's request-response logging service, and turning it on gives neither Google nor Anthropic any access to your content.

As for duration, Anthropic recommends keeping at least the last 30 days of logs. They help you understand your activity and look into possible misuse.

Don't confuse logging with data sharing, a separate setting for Claude Opus 5.6 that does give Anthropic access to your prompts to that model and its responses.